**Who can create a Claude Managed Agents agent on Amazon Bedrock**

Only a caller signed in as an IAM role can create a Claude Managed Agents agent on Amazon Bedrock. The reason is that every create-agent request has to carry a role, and only such a caller is able to send one. A missing or empty role gets the request refused with a 400 error. The field that carries the role in the beta `POST /anthropic/v1/agents` body is `execution_identity`:

```json
{
  "execution_identity": {"type": "aws_role", "role_arn": "<role ARN>"}
}
```